Verified and Community are the two directory labels on Claude's unified Plugins page, the single page for plugins, skills, and connectors. They apply to public plugins, and a public plugin shows one label or the other. The labels are part of the Plugins experience that Free, Pro, Max, and Ultra plans already have. Team plans start to receive it on November 30, 2026, and Enterprise plans get it during the following weeks.